"AI vendoring" is Anthropic's term, in its article "Preparing your security program for AI-accelerated offense," for a way of dealing with weak small dependencies. Some small dependencies score poorly on the OpenSSF Scorecard, a tool that automatically scores dependencies on signals like branch protection, signed releases and maintainer activity, perhaps because they are not actively maintained. Anthropic says organizations shouldn't continue to rely on them and should instead consider having a large language model write its own code to reimplement the functionality they actually use.